An agency developer automates client reports with a draft-and-check loop. The checker finds real problems, but it reports them in rambling paragraphs, and she can't easily tell what the next draft is supposed to change.

In Outcomes, the Claude Managed Agents (beta) feature where a grader agent reviews a writer agent's artifact, the grader's explanation is the writer's only signal. When a criterion fails, that explanation goes straight back to the writer for the revision. The rubric, the text telling the grader what "done" means, should therefore mandate the feedback format.

The recommended shape has two parts: a one-line scoreboard, followed by one bullet per failure stating what's wrong and what to do. She could add wording such as this to her rubric:

```text
Start with a one-line scoreboard. Then write one bullet per failure: what's wrong, and what to do.
```